**Q: scANVI can only be created from an existing scVI model, correct?**

That's mistaken. Initializing from a trained scVI model is the option that the scRNA-seq integration reference in the scvi-tools skill of Anthropic's bio-research plugin recommends, but the reference also shows training scANVI from scratch. scANVI is the semi-supervised model that uses cell type labels, so its own `setup_anndata` call takes a `labels_key` along with the counts layer and the batch key:

```python
scvi.model.SCANVI.setup_anndata(
    adata,
    layer="counts",
    batch_key="batch",
    labels_key="cell_type"
)

scanvi_model = scvi.model.SCANVI(
    adata,
    n_latent=30,
    n_layers=2
)

scanvi_model.train(max_epochs=200)
```

This from-scratch example uses 30 latent dimensions and 2 layers, and it trains for up to 200 epochs.